After a rebrand, a social media coordinator notices that drafts from @Claude in her Slack channel still use the old headline style. She has been fixing each one by hand and suspects that someone stored the earlier rule months ago.

Claude Tag follows the tone and terminology rules saved to channel memory, the entries kept for a channel, so an outdated rule keeps shaping drafts until it is changed. What is saved there can be both checked and corrected. To see it, she posts:

```text
@Claude what do you remember about this channel?
```

Once she finds the headline rule, she tells Claude to update that entry with the new style. The corrected rule then applies to later drafts in the channel. She words the replacement briefly, since long entries crowd out everything else in memory.